**Swap two letters, then change the audience**

Take an access token that works against the MCP server, exchange two letters close to its end, and send it. Follow with a token that is valid but meant for a different audience. These requests test whether an MCP server used by a self-hosted Claude Managed Agents deployment, with tokens obtained through workload authorization grants, refuses tokens it shouldn't accept. The required answer to each one is `401`.